A marina's booking assistant has a Go function that reports free berths. The developer described it for Claude, placed that description directly into the request, and hit two type errors: one on the description text, one on the slice.

Both come from how the Anthropic Go SDK defines tools for the Claude API. In an `anthropic.ToolParam`, `Name` is a plain string, but `Description` must be set through `anthropic.String("...")`. `InputSchema` is an `anthropic.ToolInputSchemaParam`, which carries `Properties` and `Required`. The `Tools` field expects `[]anthropic.ToolUnionParam`, so each tool is wrapped by pointer in `OfTool`:

```go
toolParams := []anthropic.ToolParam{
	{
		Name:        "find_berth",
		Description: anthropic.String("Lists free berths for a boat length."),
		InputSchema: FindBerthInputSchema,
	},
}
tools := make([]anthropic.ToolUnionParam, len(toolParams))
for i, toolParam := range toolParams {
	tools[i] = anthropic.ToolUnionParam{OfTool: &toolParam}
}
```

`FindBerthInputSchema` stands for the marina's own `anthropic.ToolInputSchemaParam` value. The request then sets `Tools: tools` in `anthropic.MessageNewParams`.